**Which scope unlocks the system prompt for local sessions?**

None does. The Claude Compliance API never returns the system prompt of a local session (one running on a user's machine, in a Claude Enterprise organization). A stand-in message takes its place, with these values:

```json
{
  "role": "user",
  "model": null,
  "provenance": {"type": "synthetic_marker"},
  "content": [
    {"type": "text", "text": "[system prompt content not shown]", "truncated": true}
  ]
}
```

Although its role is `user`, nobody typed it, and the `synthetic_marker` provenance lets you separate it from real prompts. It normally occurs once per session. Don't require it in your validation, because a session with no available content carries no marker at all.